Weeks after publishing a container image to a public registry, a developer of a bike-rental dispatch agent realizes a credential was baked into one layer. Nobody from Anthropic has been in touch, and a teammate takes that silence as proof the credential is safe. It is `ANTHROPIC_ENVIRONMENT_KEY`, the service key that lets a worker poll the work queue of their self-hosted Claude Managed Agents (beta) environment and submit results to sessions.

Silence proves nothing here. Anthropic can detect anomalous usage patterns, but it cannot know that the key was compromised. Recognizing an exposure is up to the team that holds the key.

The developer treats the published layer as a suspected leak, revokes the key and generates a replacement straight away. Revocation is validated on every request and applies from the worker's next call. The new key lives in a secrets manager and stays out of sandbox images.